**Starting size of an eval set, and growing it later**

The starting size recommended for the first eval of a Claude-powered application is somewhere from fifteen to a hundred inputs. Each bound has its own reason. Under fifteen, a single flaky case is enough to swing the score. Well above a hundred, the app's owner stops reading every case, and their approval of the set loses its point. The number is not permanent, because more inputs can be added afterwards. Plans to hill-climb (iterate on the app against the score) call for sizing by detectable change as well.